What users say and what was discussed in meetings enter Anthropic's product-management plugin through two different MCP connections, its links to external tools. Support tickets, feature requests and user conversations fall under the user feedback category, which is served by Intercom. Meeting notes and discussion context fall under meeting transcription, and the tool included there is Fireflies.